**Status-ok reps in the builder's mean**

Status-ok reps (repeated runs of a case whose status is ok) are the input to the first of two averaging steps in the `claude-api` skill's hillclimb report builder. Step one averages those reps within each case; step two averages the per-case results across cases. A custom results page repeats this order so that it agrees with `report.html`. Errored and truncated attempts are counted beside the means and never included in them.